**Q: I like auto mode in Claude Code, but in one really long conversation it started asking me about every single tool call, which defeats the point. What was happening, and has it been fixed?**

A likely cause is that the conversation grew too long for auto mode's client-side safety classifier to review. In that situation, earlier versions prompted for every tool call or failed every tool call.

Claude Code 2.1.288, released October 2, 2026, improved this. When a conversation grows too long for the client-side safety classifier to review, it is compacted instead of prompting for, or failing, each tool call. Run `claude --version` to see whether you're on 2.1.288 or later.